**I copied the `tools/list` and `tools/call` examples from the MCP 2026-07-28 spec as is. Are they complete requests?**

No, they are shortened. The tool examples in Model Context Protocol (MCP) version 2026-07-28 leave out the `_meta` request metadata purely for brevity. In real traffic, every request MUST include the required `_meta` fields, and that rule covers `tools/list` and `tools/call` like any other request. The metadata dropped from those examples consists of these keys:

- `io.modelcontextprotocol/protocolVersion`
- `io.modelcontextprotocol/clientInfo`
- `io.modelcontextprotocol/clientCapabilities`

Treat an example's `method` and `params` as an illustration of the tool-specific part of the message, and add the required `_meta` fields before your client sends anything to a server.